**A one-word edit with three consequences**

An aquarium's water chemistry assistant is deep in a long session with thinking blocks in its responses. Hours ago, a `tool_addition` block defined a custom tool called `wait`, displacing the wait tool that async tools on the Claude Messages API depend on. The developer regards renaming it as trivial and plans to patch it live.

The block sits in a `system` message, so renaming the tool or removing the block edits that message. If the message has already been sent, two effects follow. The prompt cache is invalidated from that point on, and thinking blocks that come later in the conversation can fail the prefix check.

The third consequence concerns message threads. If the assistant runs on one, the fix requires replaying the conversation in a new create request. The rename has to cover every block that defines the tool as well as its earlier calls.